Lucía runs a small mobile app team and wants her developers to type `/code-review` in Claude Code. She is also adding a subagent that writes tests and a skill about API testing to the same plugin, and she needs to know what to call each file.

The plugin-structure skill in Anthropic's plugin-dev plugin uses kebab-case, lowercase words joined by hyphens, for all three component types. A command is a kebab-case `.md` file whose name becomes the slash command: `code-review.md` gives `/code-review`, and `run-tests.md` gives `/run-tests`. An agent is a kebab-case `.md` file whose name describes its role, such as `test-generator.md` or `performance-analyzer.md`. A skill takes a kebab-case directory name, such as `api-testing/` or `error-handling/`.

Lucía therefore creates `commands/code-review.md`, `agents/test-generator.md` and the directory `skills/api-testing/`.